A bookkeeping helper for freelancers attaches an invoicing MCP server midway through a conversation with Claude Opus 5.6, and the first reply works. Writing the second turn, the developer wonders what to send back, and whether the invoicing server must be asked for its tools on every turn.

Under this Messages API beta, the reply begins with an `mcp_tool_listing` block recording the tools the API fetched from the server. Return the assistant message exactly as received, listing included, and keep both beta headers on each later request: `inline-tools-2026-09-15` and the one `mcp-client` header in use (`mcp-client-2026-09-15` or `mcp-client-2026-11-21`). The API then takes the tool list from that block and does not query the server for it again.

In Python:

```python
messages.append({"role": "assistant", "content": response.content})
messages.append({"role": "user", "content": "Which invoices are overdue?"})
# next call still passes
# betas=["inline-tools-2026-09-15", "mcp-client-2026-09-15"]
```